**Line wrapping that fails a request**

A transcript store reflows long lines or shortens long text fields when saving. The system prompt, tools and ordinary messages are resent unchanged, yet the Claude API answers with a 400. During a preserved thinking migration on a model such as Sonnet 5.5, this symptom points at the stored reasoning itself: re-wrapped or truncated text was replayed. The API treats that as a modified `thinking` block, a 400 of its own.